Claude's records for a design channel have disappeared, and Rosa, who took over as workspace administrator last week, wants to work out what happened. She keeps a spreadsheet of admin changes, but it has no matching entry.

Her organization's audit log, read through the Compliance API, answers part of the question for Claude Tag, which is Claude in Slack. It records disconnecting a workspace or an Enterprise Grid, and removing a channel's scope, the channel's Claude Tag settings. It doesn't record deletions that start in Slack, such as deleting a channel or uninstalling the app. A member's **Disconnect** in the **Home** tab isn't recorded either, nor are sessions that the **Retention period for Claude Tag sessions** setting deletes. An empty log therefore doesn't tell Rosa that nothing was deleted, since the cause may be one of those unrecorded actions.